Minutes after pasting in a new rule about lost machines, a monitoring engineer named Chidi gets a critical page claiming that zero are left. All of his Claude Code session hosts are running in a namespace called `dev-agents`.

The rule is `ClaudeRunnersBelowFloor`, a Prometheus alert for fixed fleets of runners, the processes that execute sessions in a Claude Code self-hosted environment (public beta, Team and Enterprise plans). As written, it counts only runners in the `claude-runners` namespace. Chidi must replace that name in both the matcher and `labels`:

```yaml
expr: (count(claude_code_self_hosted_runner_info{namespace="dev-agents"}) or vector(0)) < 2
for: 10m
labels: {severity: critical, namespace: dev-agents}
```

Each further namespace needs its own copy of the alert. If the scrape targets have no `namespace` label, the matcher and the label must both be removed. Otherwise the alert reads 0 and fires.